**Does the Light connector for Claude show what's waiting for sign-off?**

It does. Light's listing in the Claude marketplace says that, once the connector is connected, a user can ask Claude to find team members and see pending approvals in Light, the finance platform for a company's spend, bills, cards and accounting. Among the tools the connector lists are `get_user_details` and `approve_task`. A manager could ask Claude to look up a colleague in Light or to show the approvals that are still pending. Claude does this on the user's behalf, and the Light connector is scoped to that user's account and permissions.